**Q: My MCP client's `events/subscribe` refresh started failing with `HeaderMismatch`, though `Mcp-Name` is right. How should it recover?**

Look at the `Mcp-Param-*` headers. In the MCP Events extension proposal (SEP-3415, created 2026-10-05), these headers carry the subscription arguments that a server marked with `x-mcp-header` in the event type's `inputSchema`. Over Streamable HTTP, servers validate them against the request body and reject a mismatch with HTTP status `400 Bad Request` and `HeaderMismatch` (`-32020`).

A client that receives this error SHOULD call `events/list` again to get the event type's current `inputSchema`, then retry with the headers that schema calls for. For example, a property annotated `"x-mcp-header": "Region"` requires an `Mcp-Param-Region` header whenever it has a value in `params.arguments`.